The Usage and Cost Analytics API and the Claude Enterprise Analytics API both return cost data, and they differ in what accompanies it. The first pairs costs with an organization's token usage and serves Claude Console and Claude Enterprise organizations. The second is for Claude Enterprise organizations and places cost data beside engagement and adoption data across Claude products. An Analytics API key, created in claude.ai with the `read:analytics` scope, works with both. A Console Admin API key cannot call the Claude Enterprise Analytics API.